`messages` should only grow when your own code builds requests for Claude Fable 5.2 or Claude Mythos 5.2. Add new entries, and never change, reorder, or remove an earlier one. Two more habits protect against the Claude API's prefix check, which returns a 400 error if anything before a thinking block changed. Hold `system` and `tools` constant for the whole conversation, and send each assistant turn back exactly as the API returned it, with every block in the same order.